**Lab procedure: trying a new system prompt on one Managed Agents session**

The aim is to test a stricter prompt in Claude Managed Agents without editing the shared agent, the versioned object that holds model, system prompt and tools. The steps use the TypeScript SDK.

**1. Note the baseline.** The shared agent has web access switched off through its toolset entry:

```ts
{
  type: "agent_toolset_20260401",
  default_config: { permission_policy: { type: "auto" } },
  configs: [
    { name: "web_fetch", enabled: false },
    { name: "web_search", enabled: false },
  ],
}
```

Here `default_config` supplies the default permission policy and `configs` disables the two named tools.

**2. Pin the control session.** Passing `agent.id` as a plain string resolves to the latest version, which would shift if a colleague updated the agent between runs. The object form fixes the version:

```ts
const control = await client.beta.sessions.create({
  agent: { type: "agent", id: agent.id, version: agent.version },
  environment_id: environmentId,
});
```

**3. Override in the trial session.**

```ts
const trial = await client.beta.sessions.create({
  agent: {
    type: "agent_with_overrides",
    id: agent.id,
    version: agent.version,
    system: "You are a coding agent. Run the tests before every answer.",
  },
  environment_id: environmentId,
});
```

The `agent_with_overrides` form can override `model`, `system`, `tools`, `mcp_servers` or `skills`, and the change applies to that one session. Its `version` field is optional; it is included here so that both runs start from the same version.

**4. Cap the spend if needed.** Neither call above sets a limit. To have one, add `budget` to the create request as `{type: "limit", max_list_cost: {amount, currency}}`, with the amount in cents (`"500"` for $5). This hard cap can later be changed or removed, but a session created without a budget can never receive one.